**The saved bootstrap record in Claude Desktop**

The saved bootstrap record is a small set of values that each Claude Desktop device keeps from the last response it applied. That response comes from a bootstrap server, an HTTPS endpoint that an organization hosts to return each user's configuration as JSON. At the next launch, the app applies the settings in the record until it applies a new response. Signing out of Claude Desktop deletes the record. An administrator who needs one of these settings in force before a response arrives should also set it in the device's own configuration.